**"Compare these six libraries and tell me which to use"**

A request like this has a recognizable shape: six investigations that don't depend on each other, followed by one summary. Processing a folder of records has the same shape. Running such a job as one long loop on Claude Managed Agents (beta) is the weaker design, as it is when a single part involves enough reading to use up the agent's context. The better structure has a coordinator agent delegate the pieces to other agents, which is a multiagent session.